**Q: Transcript says `PreToolUse:Bash hook failed` with my script's stderr below it. Was the command blocked?**

No. In the Claude Code transcript view (`Ctrl+O`), a notice of the form `PreToolUse:<tool> hook failed` with your hook's stderr printed underneath is a non-blocking error, which means your hook did not stop the tool call. A block looks different: on most events it shows the message that came with it, such as `Blocked: rm commands are not allowed`. Not every failure produces a notice, though. On some events, `Notification` being one, nothing appears when a synchronous command hook fails.